Live request for proposal (RFP), due diligence questionnaire (DDQ) and security questionnaire projects can be brought into Claude, together with the user's AI library, through a connector offered in the Claude marketplace. That connector comes from AutoRFP.ai, whose listing presents the product as AI RFP software with source-grounded answers. Only people who have an AutoRFP.ai account can use it.